**`claudeCode.attachOpenFile`**

`claudeCode.attachOpenFile` is a context setting of the Claude Code VS Code extension, available from extension v2.1.271. At its default of `true`, it adds the path of the file currently open in the editor to the messages you send. Setting it to `false` narrows that behavior without removing it completely: the path is then included only together with text that you select.